**My API-based Claude Tag audit found zero violations. Can I tell leadership we're clean?**

Not yet. The lists in the Claude Tag API (beta, Claude Enterprise organizations only) leave out some access and some channels, so a policy audit includes a check in claude.ai. Bundle targets show only channels and workspaces, so a Bundle (a named set of access) attached to your Slack defaults or to a rule covering many channels doesn't appear in them. Bundles that Claude Tag manages aren't listed. Channel lists hold only channels that are set up, and Enterprise Grid workspaces that aren't set up are missing too. Review claude.ai for what the lists omit before reporting a result.